**We run Claude Sonnet 5.5 and Claude Opus 5.5. Users mostly answer fast, with an occasional 10-minute break. Is there anything cheaper than the 1-hour prompt cache?**

Yes: stay on the 5-minute cache and keep it warm with keep-alive requests, extra requests that refresh the cache before it expires. On these two models, that is the better choice when only 1 or 2 gaps in 20 fall between 5 minutes and an hour and none lasts more than about half an hour.

At default effort, Anthropic measured keep-alive requests costing 8% to 13% less than the 1-hour duration on Claude Opus 5.5, and 8% to 16% less on Claude Sonnet 5.5. Cache reads on both cost 0.05x the input price. The measured requests used `max_tokens: 1`.